"Runs on your computer" is the label attached to the connector that comes with a Claude marketplace plugin for working with API collections. Both the connector and the plugin containing it are called Bruno. With the plugin, a user can discover, inspect, edit, and run Bruno API collections from Claude.